Context usage can be checked without per-category token-count API calls in the Claude Agent SDK for TypeScript, starting with release 0.3.257. In that mode the answer is built from the usage of the last response plus local estimates. It has to be requested, because `'full'` is the default. The request is made by passing `'summary'` as the `detail` option of `Query.getContextUsage()`:

```ts
{ detail: 'summary' }
```